`is-this-a-problem` is a skill in the product-legal plugin, also called the Product Counsel plugin, in Anthropic's GitHub repository anthropics/claude-for-legal. It gives a fast triage answer to a quick legal question, typically one a product manager sends over Slack, by pattern-matching the question against the user's own risk calibration. The skill's description lists the phrases that should trigger it: "is this a problem", "quick question", "can we do X", "do I need legal review for" and "sanity check". It also covers a pasted PM question that needs a same-minute call.